One or two old exams are too few to forecast from reliably, so that situation gets flagged as a thin sample. Having none from the professor rules out a forecast entirely, leaving only a list of what the syllabus covers. Even a larger set reveals patterns rather than the next prompt, which means no specific questions are predicted. These are stated limits of the `exam-forecast` skill in the law-student plugin, from Anthropic's claude-for-legal GitHub repository.